**Q: We send our Managed Agents requests unsampled, yet a turn span still arrived. Isn't sampling supposed to silence the whole session?**

Sampling applies per request. A turn's OpenTelemetry spans follow the sampled flag of the request that led to the turn. This `traceparent` header has the flag off:

```
traceparent: 00-4bf92f3577b34da6a3ce929d0e0e4736-00f067aa0ba902b7-00
```

One exception may explain your span: the Claude API still emits an `anthropic.session.turn` span for a turn that starts when a workflow run ends, even when the session's requests had the flag off. A related rule works the other way. When a new message ends a turn that the API didn't emit, the API doesn't emit the next turn either.